A consultant moves between plants that all run the same business system, yet each one has named its added fields differently. At her newest client, a field that she expected is not there, and she wants to know whether the whole data pull will stop.

The data-consolidate skill in Claude for Manufacturing, which joins a plant's exports and connector data into one dataset, tells Claude never to hard-fail on a missing custom field. Its stated reason is that customers configure NetSuite heavily and field names vary by account. NetSuite is one of the two ERP (enterprise resource planning) systems that the skill reads, alongside Infor M3.

When a custom field is missing during the connector pull in Step 3, Claude does two things. It falls back instead of stopping, and it reports what could not be read, so the consultant sees the gap.